Delete Connector Request Block is an endpoint in Anthropic's beta organization API. It removes the organization's Connector Request Block, the record that blocks one directory connector, for the connector named by `directory_connector_id`. With the block removed, members can ask for that connector again. The call uses the DELETE method:

```
DELETE /v1/organizations/connector_request_blocks/{directory_connector_id}
```